**A compile error when reusing a live request in bulk**

The build broke as soon as a pet adoption site's developer took the request object that writes one animal's bio and passed it into a new bulk job. The compiler reports the wrong type at `.params(...)`.

In the Java SDK for Claude's Message Batches API, which processes Messages API requests asynchronously, `BatchCreateParams.Request.Builder.params(...)` accepts only a `BatchCreateParams.Request.Params`. A `MessageCreateParams` is not accepted there. The rewrite is small, because the `Request.Params` builder has the same methods: `.model()`, `.maxTokens()`, `.addUserMessage()` and `.addTool()`.

```java
BatchCreateParams.Request.builder()
    .customId("dog-204")
    .params(BatchCreateParams.Request.Params.builder()
        .model("claude-opus-5-6")
        .maxTokens(16000L)
        .addUserMessage("Write an adoption bio for a shy senior beagle")
        .build())
    .build();
```

A batch request still can't set `stream`, `speed`, `fallbacks` or `max_tokens: 0`, even where the builder has the method.